Copy and paste nearly tripped the developer of a parking-permit help bot. She had typed the developer permission once in her Terraform and meant to reuse the same string when adding the deploy account to its workspace.

The Anthropic Terraform provider spells the two values differently. Workspace membership for a service account is its own resource, and the role uses an underscore:

```hcl
resource "anthropic_workspace_service_account" "ci" {
  workspace_id       = anthropic_workspace.permits.id
  service_account_id = anthropic_service_account.ci.id
  workspace_role     = "workspace_developer"
}
```

The federation rule, which lets a workflow act as that account on the Claude API, takes a scope written with a colon: `oauth_scope = "workspace:developer"`. The first string assigns the account's role inside the workspace. The second caps what a token from the rule may do.